**The Verification Portal gave me two Azure commands. Do I forward both to our subscription owner and call it done?**

The two commands go to different roles. The first is for someone with a Microsoft Entra role such as Cloud Application Administrator, and the second is run by a subscription owner. Send the directory (tenant) ID along with the commands. Passing the setup on is the normal approach in Anthropic's Verification Portal whenever your cloud admin is someone else. For an AWS account, click **Or use the AWS CLI** to see the commands to send. Ask your admins to run everything exactly as shown, since verification checks for exactly that setup.